Longer-running work and latency-sensitive work were the two situations in which streamed sampling results were thought to matter for the Model Context Protocol (MCP). The idea was also judged to fit better once MCP tools supported streaming too. It was recorded only as a possible follow-up, outside the scope of the proposal that added tool calling to the `sampling/createMessage` method, through which servers request model output from clients. That proposal is SEP-1577, Sampling With Tools, created on 2025-09-30.